An engineering manager at a logistics company opens the issue tracker and finds three tickets updated overnight. She wants to know whether a teammate made the edits or the assistant in the team's Slack channel did, and she has considered asking everyone to sign their changes.

Claude Tag, which lets people work with Claude in Slack, already separates the two. In channels, Claude acts under its own service accounts, which are accounts belonging to the agent and not to a person. The tracker, like any connected system, sees the agent's own account, so actions Claude takes in connected tools are attributable to those service accounts. She can look at which account made each edit.

The exception is a one-to-one DM from a member who has connected a Claude account, which runs on that member's own claude.ai account.